The access that an administrator already holds often determines how they can collect claude.ai project IDs for project tags (beta). A role allowed to view spend by project unlocks the **Export CSV** on the spend by project or tag page. The `read:analytics` scope works once the Claude Enterprise Analytics API is turned on. The `read:compliance_user_data` scope, which reads all chats, files, and projects and therefore needs a key separate from the tagging key, opens List projects once the Compliance API is turned on.